**Handing coordination to a different session**

Partway through a job you might want a teammate with relevant context to take over coordination of the group. Claude Code offers neither promotion nor a handover for this. The coordinating role belongs to the main session for as long as that session lives. The role is called the lead, and its being fixed is a current limitation of agent teams, an experimental feature enabled with `CLAUDE_CODE_EXPERIMENTAL_AGENT_TEAMS=1`.